Lena's platform team asks her to reword the small line of tips under the Claude Code input box so that it points to their own command. She can see the line on screen but doesn't know what to call it in code.

Claude Code lets a mod, a plugin with hooks in code, redraw its status lines. Each is a render site, a named place that a `ui.render` hook selects with a filter:

| Site | Line |
| :- | :- |
| `Spinner` | Animates while Claude works |
| `ToolProgress` | A running tool's live progress |
| `TurnDuration` | Closes a turn |
| `InfoNotice` | Status lines under the logo |
| `SessionMode` | Mode labels in the footer |
| `PromptHint` | The hint under the prompt |

Lena's line is `PromptHint`, so she passes `{ component: 'PromptHint' }` as the second argument to `on`. Returning her own element tree without calling `next` replaces Claude Code's drawing, and returning `next(e)` leaves it unchanged.